The label is right, yet a Google Cloud key for a birdwatching identification app won't pass Claude Platform's check. Its developer has two other suspects worth examining.

The first is the key version. Verification of customer-managed encryption keys (CMEK) on Google Cloud KMS requires the key's primary version to be enabled, so a disabled or destroyed version makes it fail.

The second sits above the key, at the organization level. Domain restricted sharing is an organization policy that blocks the grant to Anthropic's service account, and verification keeps failing until an exception is added. To see whether the grant is there, she runs:

```bash
gcloud kms keys get-iam-policy <your-key-name> \
  --project=<your-project-id> \
  --location=<region> \
  --keyring=<your-keyring-name>
```

After enabling the primary version or adding the exception, she verifies the key again.